**Q: Our developers already send Claude Code traffic through LiteLLM. Can the Claude add-ins for Excel and PowerPoint go the same way, and what would I need?**

Yes. Claude's Office add-ins (Claude for M365) have an LLM gateway connection path that matches the pattern Claude Code uses. An LLM gateway is a service your organization places between the add-in and the model provider: the add-in's requests go to the gateway, and the gateway routes them to the provider you chose. LiteLLM, Portkey, and Kong are examples, and other gateways work on this path too.

On top of the requirements shared by all third-party paths, the gateway path needs two things from your IT team: the gateway URL and an API token. Anthropic cannot provide or reset those credentials.